**ccstatusline and starship-claude**

ccstatusline and starship-claude are community projects that provide pre-built configurations for the Claude Code status line, the customizable bar at the bottom of the interface that displays a script's output. Their configurations come with themes and additional features. ccstatusline is hosted at https://github.com/sirmalloc/ccstatusline, and starship-claude is hosted at https://github.com/martinemde/starship-claude.